Yuki maintains a Claude Code plugin that resizes images with a package that compiles a native module during `postinstall`. On users' machines the package downloads but never builds, so her README tells everyone to run a manual setup step.

The cause is Claude Code's automatic dependency install, which runs with `--ignore-scripts`, so `preinstall`, `install`, and `postinstall` scripts don't execute. When that install can't provide a dependency, the fix is to install it from one of the plugin's hooks into the plugin's persistent data directory, `${CLAUDE_PLUGIN_DATA}`.

The same approach covers the other dependencies that the automatic install leaves out:

* Packages that need their lifecycle scripts to build, as in Yuki's case
* Python dependencies
* Dependencies of plugins locked with Yarn or pnpm
* Dependencies that aren't registry packages, such as git dependencies